An IT administrator at a university already manages her institution's connection to Anthropic's Compliance API. When the audit office asks her to start pulling transcripts of Cowork sessions begun on the web or on phones, her first question is practical: does she need to request a new credential?

She does not need a new key. Anthropic says the Compliance Access Key an organization already has works for retrieving these transcripts, with the `read:compliance_user_data` scope. Her task is to confirm that the key she uses carries that scope, then call the two endpoints:

```
GET /v1/compliance/apps/sessions/remote
GET /v1/compliance/apps/sessions/remote/{session_id}/messages
```

The first lists Cowork sessions started on claude.ai web or mobile, and the second returns one transcript. Anthropic announced this access on August 3, 2026, in beta, for Claude Enterprise organizations.